Numbers Game – Square, the Claude marketplace plugin that books a client's Square activity into QuickBooks Online or Xero, handles payouts and fees as one of the tasks a user can ask Claude for. Booking them has two parts. Each Square payout is matched to the bank, and the processing fees for that payout are recorded. The plugin also appears in the marketplace under the name NumbersGame MCP Square.